Leila, a solo developer with a bookkeeping agent, has tried several money-saving changes one at a time and now wants to stack them. She is unsure which setup to build on.

When combining Claude API cost levers, the Claude Cookbook's "Cost Optimization on the Claude API" (August 9, 2026) starts from the cheapest configuration that passes the full eval, its set of ten scored claims. In the saved run that was Sonnet at medium effort with auto caching on, which scored 10/10 in both trials at $0.0500 and $0.0494 per task. Sonnet at low effort slipped to 9/10 and 8/10, and Haiku alone scored 7/10 and 4/10.

Leila should sweep models and effort levels on her own eval, pick the cheapest one that passes everything, and layer further levers on it. Her winner may not be Sonnet at medium effort, because agent loops are nondeterministic and local results may differ.